A travel-booking app starts agent runs from its backend, and one of them seems stuck. The developer has been listing its events over and over, and she would prefer to watch it work and step in when needed.

For Managed Agents, the `ant` CLI can attach her terminal to a session that already exists:

```sh
ant beta:sessions connect sesn_011CZkZAtmR3yMPDzynEDxu7
```

The argument is the session ID. On connecting, the command loads the transcript and then follows the session live, so she sees both the history and new activity. It also lets her act: she can send a message, interrupt the agent, or allow or deny a tool call that is waiting for approval. If the booking agent is paused on such a call, she can answer it there.

The terminal view needs an interactive terminal. Ctrl+C detaches and leaves the session running.